**After editing `claude_desktop_config.json`**

`claude_desktop_config.json` is the file in which Model Context Protocol (MCP) servers are listed for Claude for Desktop, under the `mcpServers` key. Once a server such as the tutorial's C# weather server has been added there, two actions finish the setup. The user saves the file and then restarts Claude for Desktop.